**Keeping a dashboard open while the chat continues**

Some app interfaces need more room than an inline spot in a Claude conversation gives them. A user might want a dashboard to remain on screen while they keep sending messages to Claude. For an MCP App, Claude meets this need on the web and in Claude Desktop by moving the app to a larger area. One such area is the side panel, which some organizations and conversations don't have, and the other is full screen.